A museum's fundraising manager keeps donor totals in a spreadsheet and the board presentation in a slide deck. She uses an AI assistant in both programs, and she is tired of describing the same figures twice, once for the numbers and again for the slides.

Anthropic addressed this in its article "Advancing Claude for Excel and PowerPoint." It announced that Claude for Excel and Claude for PowerPoint, its add-ins for those two Microsoft applications, began sharing the full context of a user's conversation across all open files. Every action Claude takes in one application is therefore informed by everything happening in the other.

For the fundraising manager, the method is to keep the workbook and the deck open together. What she explained about the donor totals while working in Excel is part of the conversation when she asks for slide edits in PowerPoint.